**Q: A teammate wants to add a length check on the skill IDs that come back from `anthropic_beta_skills`. I told him the shape of those IDs isn't guaranteed to stay put. Am I right?**

You are. In the `anthropic_beta_skills` data source of the Anthropic Terraform provider, each entry in `items` has an `id` string that is the skill's unique identifier, and the format and length of these IDs may change over time. A check built on the current length or pattern could therefore start failing on valid IDs. Pass the value along as it arrives:

```hcl
data "anthropic_beta_skills" "all" {}

output "skill_ids" {
  value = data.anthropic_beta_skills.all.items[*].id
}
```